**The `+`, `-` and `~` line marks in html-plan**

`+`, `-` and `~` are the marks shared by the line-based blocks of the html-plan plugin, which turns a plan into one HTML page. Each is written at the start of a line. A `+` means the line is added or proposed, a `-` means it is removed, and a `~` means it is changed. A `doc-calls` block, which lists call trees, shows all three:

```
~ <Composer/>                                  @ web/src/composer/Composer.tsx:41
+   <**SendLaterMenu**/>                       @ web/src/composer/SendLaterMenu.tsx:12
-   legacyQueue(message)                       @ web/src/composer/queue.ts:30   -- no longer used
```